`anthropic.BetaContextManagementConfigParam` is the Anthropic Go SDK struct that configures context editing and compaction, both beta features of the Claude API. It is assigned to `ContextManagement` on `anthropic.BetaMessageNewParams`, and its `Edits` field is a `[]anthropic.BetaContextManagementConfigEditUnionParam` listing the edits to use. The request is sent with `client.Beta.Messages.New`. This example selects the compaction edit together with its beta.

```go
params := anthropic.BetaMessageNewParams{
    Model:     "claude-opus-5-6",
    MaxTokens: 16000,
    Betas:     []anthropic.AnthropicBeta{"compact-2026-01-12"},
    ContextManagement: anthropic.BetaContextManagementConfigParam{
        Edits: []anthropic.BetaContextManagementConfigEditUnionParam{
            {OfCompact20260112: &anthropic.BetaCompact20260112EditParam{}},
        },
    },
    Messages: []anthropic.BetaMessageParam{ /* ... */ },
}
resp, err := client.Beta.Messages.New(ctx, params)
```